**Q: I launched the employment-legal setup from inside a project folder and got a "Heads up" about being project-scoped. What's that about, and do I need to fix it?**

The `cold-start-interview` skill of the `employment-legal` plugin (anthropics/claude-for-legal) tells Claude to give this warning once, before the orientation, when the working directory is inside a project rather than your home directory. The plugin may be project-scoped, which means it can read only files in that directory, not documents in places like Downloads, Documents or Dropbox. Claude asks you to confirm one of two choices before going on: continue with project scope and move files into the folder, or pause and reinstall user-scoped as described in QUICKSTART.md. From the home directory, the check is skipped silently.